To show chess students that the coach has read their move, one developer flips each chat bubble to "read" after a fixed delay. Slow analyses make the label wrong.

Claude Managed Agents reports the real state through `processed_at`, which is `null` while a `user.message` is queued and a timestamp once the agent has processed it. A TypeScript client branches on it while reading the session's event stream:

```ts
for await (const event of stream) {
  if (event.type === 'user.message') {
    if (event.processed_at == null) onQueued(event.id)
    else onProcessed(event.id, event.processed_at)
  }
}
```

`onQueued` and `onProcessed` are the app's own functions. The bubble is drawn before the server assigns an `event.id`, and pairing the two is up to the application. Typical approaches use the return value of `events.send()` or FIFO ordering, where the oldest unmatched bubble takes the next ID.